**Analytics additions in the Anthropic PHP SDK, versions 1.22.0 and 1.23.0**

Organization plugin analytics gained plugin IDs in version 1.22.0 of the Anthropic PHP SDK, released on 2026-12-16. User analytics gained counts of connector file uploads and connector file downloads in version 1.23.0, released on 2026-12-18. The analytics users report also changed in version 1.23.0, which added each user's tagged request count to it.